Priya does all her development on a MacBook, but most of the sales team who will use her local Claude Desktop tool carry Windows laptops. It runs fine for her, and she is tempted to send it out today.

Her tool is packaged as an MCP Bundle (MCPB), a `.mcpb` archive holding a local MCP server and a `manifest.json`, so she has two things to do first. Claude Desktop runs on macOS, identified as `darwin`, and on Windows, identified as `win32`. An MCPB specifies which platforms it supports in the `compatibility` section of `manifest.json`, so Priya declares both there. She should also test the bundle on both platforms even though she primarily develops on one, which means installing it in Claude Desktop on a Windows machine before the sales team receives it.